# Decision Guide: Which Finance Skill to Use in Claude Cowork

The Finance plugin for Claude Cowork streamlines finance and accounting work, including journal entries, reconciliation, financial statements and variance analysis, and helps with audit prep and month-end close. It arrives with `/journal-entry` and seven other close-week skills, structured to read source documents and turn out a structured accounting record. The choice depends on the job in front of you.

| You need to | Use |
|---|---|
| Prepare journal entries for month-end close with proper debits, credits and supporting documentation | `/journal-entry` |
| Run the month-end close process with task sequencing, dependencies and status tracking | `/close-management` |
| Make a shipped skill follow your own practices and expertise | Customize the plugin skill |
| Reuse a task you just finished, such as extracting ASC 606 revenue recognition fields from contracts | Save the task as a new skill |
| Have every revenue accountant extract contracts the same way | Share the customized skill |

The first two rows differ in scope. `/journal-entry` produces the entries, while `/close-management` organizes the close process and tracks its status.

For the third and fourth rows, treat a plugin skill as a starting point. A prompt like this one covers both routes:

```
Make what we've done in this task so far into a skill, or edit the /journal-entry skill with my feedback.
```

A few minutes of conversation is enough, and the skill runs with your standards from then on.

The last row applies once a contract-to-ledger skill has been customized. It then carries your field list, your policy memo and your definition of a standard deal. Shared with the team, it gives every revenue accountant the same extraction and keeps the exception queue as one list rather than five inboxes.